The grader determinism check applies to evals of models, prompts or configurations on Claude Platform. It consists of running the grader, the function that scores an output, twice on the same output and comparing the results. A changed result shows that grader variance exists on top of model variance. The requirement is that a grader be either deterministic or have its variance measured, so any variance found this way is quantified and reported.